Pablo is a designer at an agency that is considering the Abency plugin for Claude. His artwork lives in Canva, and he wants to know whether the plugin has anything for it or deals only with posts, search and advertising.

Abency's tool list in the Claude marketplace includes two Canva tools, whose names refer to listing designs and exporting a design:

```
canva_list_designs
canva_export_design
```

The same list holds four more tools outside the post, keyword, Search Console and ads groups:

```
get_brand
get_connections
get_work_order
hours_summary
```

Going by their names, these concern a brand, connections, a work order and a summary of hours. Pablo can therefore tell his team that Canva does appear among Abency's tools, as `canva_list_designs` and `canva_export_design`, in a plugin that connects Claude to a marketing agency and manages its brands through a single connection.